**Q: Everyone says "be specific" when prompting Claude. Specific how?**

There are two main approaches. The first is output quality guidelines, a list of qualities the finished response should have. For a short story, that could be a word limit or a required supporting character. The second is process steps, which are specific steps for Claude to follow, such as brainstorming several talents for a character and then picking the most interesting one.

A simple way to tell them apart: guidelines describe what the result should look like, and steps describe how Claude should work toward it. You don't have to pick just one, since professional applications often use both in the same prompt.